A freelance developer pays for API usage herself and worries that an unattended review agent could keep looping through a client's repository all night.

The Claude Agent SDK has two caps for this in `ClaudeAgentOptions`. `max_turns` limits the agentic loop and `max_budget_usd` limits spend:

```python
options = ClaudeAgentOptions(max_turns=20, max_budget_usd=0.25)
```

Exceeding either one ends the run with a terminal error result, `error_max_turns` or `error_max_budget_usd`. The Python SDK raises that result to her code as a `ResultError`, a typed exception added in `claude-agent-sdk` 0.2.140, so she should install that release or later and catch it with `except ResultError`.

The budget is not a hard ceiling. The run stops once spend has already exceeded `max_budget_usd`, so a cycle can finish above the cap, and she should choose the number with that overshoot in mind.